Support contacts and the internal help contact are two separate settings in a Claude Enterprise organization, and they point in different directions. Support contacts control who can reach Anthropic's human support team. The internal help contact setting tells members whom to contact inside their own organization when they need help with Claude.